Seating two hundred wedding guests around feuds and friendships is a reasoning problem, so an event-planning app ran that step with extended thinking, in which Claude works through a problem step by step. A shared config file in the app set the nucleus sampling parameter `top_p` to 0.9 for every request. The developer wondered whether the seating requests could carry that setting too.

The Claude API release of May 22, 2025 allowed `top_p` to be set when extended thinking was enabled, with values between 0.95 and 1. The shared 0.9 fell outside that range, so the seating step needed its own value, for example:

```json
"top_p": 0.96
```

The same release changed the Messages API default for `top_p` from 0.999 to 0.99 for all models. Both of those numbers lie within the 0.95 to 1 range.